`budget_reached` leaves a Claude Managed Agents client with a choice that terminal idle reasons do not offer. This `stop_reason.type` on `session.status_idle` means that the session hit its spend cap and paused. The session is not terminal, yet no event can resume it. One option is to change the session's `budget`, typically by raising it, or to remove it. The other is to break out of the stream loop and treat the session as done.